From $1 at the low end to $50 at the high end, a million tokens can carry five different prices on this verification-gated model. The cheapest is a prompt cache read. Ordinary input is $10, writing to the cache costs $12.50 for the 5-minute duration or $20 for the 1-hour duration, and generated output tops the list at $50. Those are the per-million-token rates of Claude Mythos 5, and the $1 read price should not be assumed for other Claude models.